A smart-building controller generates one tool definition per device type, currently 35 of them, and asks the API to enforce every tool's schema with `strict: true`. On Claude Opus 5.6 it works. The identical request to `claude-fable-5-2` comes back as a 400 error.

The request has crossed a schema complexity limit of structured outputs, the feature behind strict tools. Claude Fable 5.2's limits are lower than Claude Opus 5.6's. For example, it allows 20 strict tools where Claude Opus 5.6 allows 256, and a request over a limit returns a 400 error. The controller needs to send 20 or fewer strict tools per request, such as only those for devices in the building at hand. The strict tool count is one of the limits, so check each migrated request against all of Claude Fable 5.2's schema complexity limits before moving traffic.